Rotating a secret stored in GitHub has become a chore for the team behind a wildlife-camera captioning tool. They want workflows that deploy with nothing stored.

On the Claude API, five resources in the Anthropic Terraform provider let GitHub Actions workflows act as a service account. An admin applies them after `ant auth login --profile admin --scope org:admin`. Four look like this:

```hcl
resource "anthropic_workspace" "cams" {
  name = "cams"
}

resource "anthropic_service_account" "ci" {
  name = "cams-ci"
  lifecycle {
    create_before_destroy = true
  }
}

resource "anthropic_workspace_service_account" "ci" {
  workspace_id       = anthropic_workspace.cams.id
  service_account_id = anthropic_service_account.ci.id
  workspace_role     = "workspace_developer"
}

resource "anthropic_federation_issuer" "github" {
  name       = "github-actions"
  issuer_url = "https://token.actions.githubusercontent.com"
}
```

The issuer's signing keys come from OIDC discovery. An organization that already has a GitHub Actions issuer imports it instead. The fifth resource, `anthropic_federation_rule`, references the issuer, targets the service account, and states which workflow runs qualify.